**I'm traveling soon and will be face to face with people whose language I don't speak. Does Claude have anything for that, or do I just use voice mode?**

The feature that fits is live translation, which you use on your phone. It's meant for talking in person with someone who speaks another language, which is your situation. Voice mode serves a different purpose: it's a spoken conversation between you and Claude, which you can hold in many languages (those other than English are in beta). So use voice mode when Claude is the one you want to talk with, and use live translation on your phone when the other party is a person standing in front of you.